A memory store holds text documents, each located at a path, and each of those documents is called a memory. To read one from a Terraform configuration, Anthropic's provider offers the data source `anthropic_beta_bedrock_memory`. That provider manages an Anthropic organization and its Claude Managed Agents resources as code. It is currently a public beta release, and `terraform init` installs it from the Terraform Registry for any configuration that uses the following address:

```hcl
source = "anthropics/anthropic"
```